The @ prefix in Claude Code, placed in front of a file path, injects the entire file into context along with its `CLAUDE.md` tree. Context is the text that the model considers on each turn, so everything injected takes up space there. A bare path works differently, because it lets Claude open the file and read selectively.

```
@src/auth.ts    injects the whole file plus its CLAUDE.md tree
src/auth.ts     lets Claude open the file and read selectively
```

When the aim is to save tokens, the bare form is the one to use.